Active developers, session counts, and the ways teams are using skills and plugins are all measures of how far AI has been adopted across an organization. An on-demand technical webinar on claude.com about running Claude Code on Google Cloud covers measuring adoption in those terms. It is called "How to control costs and show ROI for Claude Code on Google Cloud", with ROI short for return on investment.